Autonomous browser actions, each checked in advance by a safety classifier, came with a release that Anthropic announced on August 26, 2026. The classifier confirms two things before an action runs: that the action is safe and that it fits the user's request. This check is what stands in for approving every step by hand. The release was the general availability of Claude in Chrome, which from that date was offered on all paid Claude plans.